Two ferry operators' timetable bots are built by the same agency, each in its own workspace. The first has been writing to the agency's Amazon S3 bucket for weeks. The developer points the second at that bucket too, and a watcher script reports fresh files within seconds.

That signal proves nothing here. With customer-owned storage in Enterprise Frontier Safeguards (EFS, in beta), new objects under `slab/` or `safeguards-data/slab/` normally show that a workspace's Sealed Safety Data is reaching your bucket. When another workspace already sends data to the same bucket, new objects don't show that this workspace's change took effect. Until it does, the second workspace's Sealed Safety Data might go to Anthropic-managed storage. The step to take is to ask your Anthropic account team before sending real traffic through the second workspace.